To see how spend, conversions, cost per conversion and return on ad spend (ROAS) differ by social ad platform between this period and the one before, a user of the Windsor.ai for Social Ads plugin in Claude has this command:

```
/compare-channels
```

For a report on campaign performance that spans all connected paid social accounts on Meta Ads, TikTok Ads, LinkedIn Ads, Pinterest Ads and Snapchat Ads, the same plugin offers another:

```
/campaign-report
```